**We're heading toward a library of a hundred or more Agent Skills. What should go in the frontmatter versus the body so that Claude chooses well?**

Put whatever Claude needs for choosing into the `description` field, and leave the how-to for the rest of `SKILL.md`. Each Skill has exactly one `description`, located in the YAML frontmatter, and Claude uses it to select the right Skill from potentially 100+ available ones. At startup only the name and description of each Skill are pre-loaded, and `SKILL.md` is read once the Skill becomes relevant.

That division gives you a test for every description: does it contain enough detail for Claude to determine when this Skill applies? Implementation details, such as steps and code samples, belong in the body.